**`completed` activity, `null` attestation: urgent or Expected**

`completed` on the newest stored `attested`, `changed`, or `renewed` activity, set against a `null` `attestation`, splits two ways in the Compliance API's daily Security posture check. It is urgent (row 6) when `created_at` is later than your first run and the first run comparing it shows `status` `failed` with a `current_value`: the Security posture page may show a failing check as Passed, so flag for review without waiting. Otherwise it is Expected (row 7), since the response never shows it, as long as `status` is neither `not_attested` nor `failed` with a `null` `current_value`.